**Q: We want our EFS workspace to use a customer's key. Should I create the workspace today and sort out the key whenever that feature turns up?**

Hold off on the workspace. Customer-managed keys are optional when you offer Enterprise Frontier Safeguards (EFS) on Claude Platform, but access to them can take a day longer than EFS access itself. To use your own key or a customer's, open the Claude Console's Data retention page (platform.claude.com/data-controls/retention) and select **Organization**. Wait until **Encryption keys** shows up there before you register the key or create the workspace. If a day passes and it still hasn't appeared, ask your Anthropic account team or contact support.